A Code session message that fails after a user turns on fast mode can mean the Claude API or the LLM gateway refuses fast mode for that model. Turning fast mode off ends the failures. A session that stays at standard speed points elsewhere: the Claude Console organization disallows fast mode, or Google Cloud declined the fast request. To avoid trouble in Claude Desktop on third-party (3P) 20.10192.0 or later, confirm that the provider (the Claude API, Google Cloud's Agent Platform, or an LLM gateway) offers fast mode for a model before setting `supportsFastMode` to `true` on its `inferenceModels` entry.